Marta coordinates campaigns for a regional credit union. A colleague at another company told her that Claude can store a design process and rerun it with a short command. When Marta wants to do this after finishing her launch graphics, she finds that the option is turned off for her.

The feature her colleague described is a skill, a set of steps written down for Claude to follow. If skills are off for a user in Claude, the fallback for repeating a launch design process is to keep the first message that produced the design and reuse it. In Marta's case, that message named the artboards she needed, said which wording was approved, and asked Claude to list its own wording. She holds on to it and sends it again for the next launch, changing the formats and file names to match.